**I'm new to Claude Code and I'd love for security mistakes to get caught while Claude is still writing the code, not hours later. Which tool does that?**

The security guidance plugin does. It is the in-session security layer for Claude Code: it looks for common vulnerabilities in the code Claude writes, and those problems get fixed in the same session. It is a different plugin from the Claude Security plugin, which you run on demand for a multi-agent deep scan of a repository or a diff. Choose the security guidance plugin for feedback during writing. To examine code that already exists, such as a whole codebase or a branch's changes, run a Claude Security plugin scan.